The social-content-engine skill, part of Anthropic's small-business plugin, covers the case where the Canva API quota is hit even though a budget was planned. Claude is to stop instead of looping on retries, show the owner the progress made so far, and ask how to continue. The three options are dropping to single candidates per row, pausing for an hour, or moving on to captions with the designs already done.